**Allowing only your own admin console configuration on a device**

An administrator may want Claude Desktop devices to keep the organization's Enterprise Admin Console configuration if they have it, and to disregard the console configuration of any other organization. Setting `forceLoginOrgUUID` in the managed profile produces that result, on Claude Desktop 2.37337.0 or later. One detail applies to profiles that also name an inference provider: the profile's provider is what the device uses, except when a user signs in with a claude.ai account.